An off-by-one mistake at the edge of an urgency band can drop the most pressing contract deadlines into a less urgent group. To prevent that, days 14, 45 and 90 are each assigned to one band only, so a deadline 14 days out sits in the 14–44 day band and not also in the 0–13 day band. Half-open intervals of this kind, where no deadline can land in two bands, are how the renewal-tracker skill of the commercial-legal plugin in Anthropic's claude-for-legal repository sorts cancel-by dates.